A request such as "bulk transaction upload failed" or "missing required columns" concerns the column names of a TRES Finance upload CSV. Both wordings, along with "validate TRES upload CSV", "transaction CSV template headers" and "fix my CSV headers", are among the trigger phrases named by the `tres-upload-tx-header-validation` skill, which belongs to the TRES Finance plugin for Claude Code.